**Adding and managing one user's profile in Zoom Contact Center**

To add a single user's profile to Zoom Contact Center, send a POST request, which the API identifies as `createUser`:

```
POST /contact_center/users
```

From then on, that profile lives at `/contact_center/users/{userId}`. A GET there retrieves it through `userGet`, a PATCH modifies it through `userUpdate`, and a DELETE removes it through `userDelete`. Browsing the profiles as a list means sending GET to `/contact_center/users`, the operation whose ID is simply `users`.